**Interface contract: the `oauth_exchange` assertion callback**

*Parties.* The client is a self-hosted Claude Managed Agents server whose `inference.credentials.supplier` is `oauth_exchange`. The service is an HTTP callback that you build. It returns an assertion, a signed statement (usually a JWT) that the server uses to obtain a short-lived token for your model gateway.

*Client authentication.* The server's `assertion.auth` setting selects one of these:

```yaml
# Client certificate
auth: { type: mtls, cert_file: /etc/callback/client.pem, key_file: /etc/callback/client.key }
```

```yaml
# Bearer token read from a file
auth: { type: bearer_file, token_file: /etc/callback/token }
```

*Request.* The method is `POST`, and the body looks like this:

```json
{
  "version": 1,
  "purpose": "inference",
  "session": {
    "id": "sesn_011CZkZAtmR3yMPDzynEDxu7",
    "agent_id": "agent_011CYm1BLqPXpQRk5khsSXrs",
    "environment_id": "env_01595EKxaaTTGwwY3kyXdtbs"
  },
  "principal": {
    "issuer": "https://login.example.com/oauth2/default",
    "subject": "00u1a2b3c4d5e6f7g8h9"
  },
  "request_id": "req_011CSHoEeqs5C35K2UUqR7Fy"
}
```

The callback should ignore any field it doesn't recognize.

*Response.* The callback answers with status `200`:

```json
{ "assertion": "<signed JWT>", "reuse": "session" }
```

*Meaning of `reuse`.*

| Value | Who can use the token | Return it when |
| --- | --- | --- |
| `session` (default) | Only the session in the request | The token names one user |
| `deployment` | Sessions share it | The token names your organization and no person |

*Failure behavior.* When the callback fails, or the OAuth token endpoint fails afterward, the server ends the turn with a `session.error` event whose type is `model_request_failed_error`. The session itself remains usable. The cause is written to the server log, on a line containing `credential supplier failed`.